**Q: Calling the Claude API over raw HTTP, no SDK. A 429 came back with `retry-after: 20`. Is that milliseconds, seconds, or a timestamp?**

Seconds. On a Claude API 429 response, `retry-after` is the number of seconds to wait before you retry, so a value of 20 means pausing for 20 seconds and then resending the request.

Write your handler so that it copes with the header being absent. A 429 caused by reaching your usage tier's monthly spend cap has no `retry-after` header at all, and substituting a default delay won't work there, because retries fail until access resumes. On the Messages API you can confirm that case by checking whether `error.details.error_code` is `enforced_spend_limit_reached`.